**Using Anthropic's recommended fallback models**

A developer handling refusals on the Claude API can rely on Anthropic's recommended fallback models, applied according to the category of the refusal. Doing so needs the `server-side-fallback-2026-07-01` beta header on the request. The option belongs to server-side fallback, a beta feature when the option arrived on July 24, 2026, and it is the `"default"` mode of the `fallbacks` parameter.